**Q: How does the Claude Fable 5 field guide sort out what you know and don't know about a problem?**

The author of "A field guide to Claude Fable 5" (claude.com, July 6, 2026) breaks a problem down in 4 ways when bringing it to Claude:

- **Known Knowns** are essentially what is in the prompt, the things you tell the agent you want.
- **Known Unknowns** are what you haven't figured out yet and are aware you haven't.
- **Unknown Knowns** are so obvious that you would never write them down, though you would recognize them on seeing them.
- **Unknown Unknowns** are what you haven't considered at all, including knowledge you aren't aware of and how good something can be.